Platform availability for adaptive thinking, Claude's per-request choice of whether and how long to reason, is stable everywhere it is offered:

- Claude API
- Amazon Bedrock, including bedrock-runtime
- Claude Platform on AWS
- Claude Models on Google Cloud, in both Anthropic managed and Google managed forms
- Microsoft Foundry

The feature is eligible for zero data retention (ZDR), with restrictions that apply to Covered Models.